**Only two failing cases to read**

Imagine a randomly drawn slice for improving a Claude app against an eval turns out to contain just two failures, too few for a recurring cause to stand out. The fix is a larger slice, not a swap that brings in the lowest scorers by hand. Somewhere between a handful and a couple dozen failures is the target. The analyzer that proposes changes may still spend its attention on those failing transcripts. The slice being sized here is the hill-climb's train set.